The Cafeteria connector for Claude provides five tools: `custom_table_offer`, `mention_count`, `query_cafeteria_tables`, `request_custom_table` and `top_entities`. The connector lets brand and research teams with a Cafeteria account query the responses from young consumers, which Cafeteria calls Gen Next, that their organization has access to. Its data tools are read-only, and its only write action notifies the Cafeteria team about a custom table the user asked for.